Drafting a new MCP proposal, Arjun needs errors for "no such thing" and "quota reached", and he is about to invent two fresh numbers. The MCP Events extension (SEP-3415, created 2026-10-05, status Final) already introduced five codes meant for reuse: `NotFound` (`-32023`), `Forbidden` (`-32024`), `ResourceExhausted` (`-32025`), `Unsupported` (`-32026`) and `CallbackEndpointError` (`-32027`).

They are general-purpose and not scoped to events. Each conveys its specifics through a typed `data` payload, the same pattern as `UnsupportedProtocolVersionError.data`, so one code covers a family of conditions while clients still branch by code, method or a `data` discriminator. Future SEPs SHOULD reuse them and not introduce overlapping codes, so Arjun picks `NotFound` and `ResourceExhausted`.

He confirms the numbers in the current specification. They assumed that only `-32020` to `-32022` were allocated at acceptance and were provisional until then.